The maintainer of a ten-year-old library catalog system is wary of letting an AI tool repair a bug. He fears unfamiliar-looking code, or files changed without his knowledge.

Anthropic's article "Fix software bugs faster with Claude" (October 28, 2025) addresses both concerns for Claude Code, its command line tool for agentic coding. According to the article, once Claude Code identifies an issue, it proposes targeted fixes that match the project's coding style and conventions, and each suggestion follows existing patterns and architectural decisions.

The article also says every edit is local, permissioned and reversible. By default, Claude Code requests permission before modifying files, so that the developer keeps control over the codebase. After a fix, the maintainer can review it with a prompt from the article:

```
> Explain the changes you just made
```